The prohibitions in the AI Contribution Policy of the Model Context Protocol (MCP) project are about taking part in conversations. They cover overly verbose unedited AI-generated issues, AI-generated messages in the contributor Discord, AI-generated comments or replies, and AI-generated multimedia. The project explains that everyone benefits from engaging with and learning from humans where it matters most, and it does not want AI used in direct human-to-human communication. Disclosed AI help with work such as code generation and bug fixes remains welcome.